Fast subagents, rapid exchanges, clearly specified tasks, and other work done at high volume share one recommended effort setting on Claude Fable 5.2. At that setting the model outperforms past models on coding evaluations, and in tests by Anthropic it came near the scores that Claude Fable 5.1 earned with more effort. The setting is `low`, the bottom of the effort scale that controls thinking, tool calls, turn time, and token use.